With a GitHub Actions issuer (`fdis_...`), a service account (`svac_...`) and a workspace (`wrkspc_...`) already in place on Claude Platform, one call connects them for deploys from `main`. It needs a subject prefix for the branch, a `repository_owner` claim of `my-org`, a scope and a token lifetime. In the Anthropic Python SDK, authenticated with an `org:admin` OAuth token, that Workload Identity Federation (WIF) call is `client.organization.federation.rules.create(...)`.

```python
client = anthropic.Anthropic()

rule = client.organization.federation.rules.create(
    name="gha-deploy",
    issuer_id="fdis_01ABCDEFabcdef0123456789XY",
    match={
        "subject_prefix": "repo:my-org/my-repo:ref:refs/heads/main",
        "claims": {"repository_owner": "my-org"},
    },
    target={
        "type": "service_account",
        "service_account_id": "svac_01ABCDEFabcdef0123456789XY",
    },
    workspace_id="wrkspc_01JwQvzr7rXLA5AGx3HKfFUJ",
    oauth_scope="workspace:developer",
    token_lifetime_seconds=600,
)

print(f"id: {rule.id}")
print(f"name: {rule.name}")
```